**Before I build a workflow around the PDF Viewer plugin, what does it explicitly not cover?**

Three things are listed as out of scope in the plugin's `view-pdf` skill, found in the GitHub repository anthropics/knowledge-work-plugins. The first is summarization and text extraction, for which the skill tells Claude to use the native Read tool instead. The second is certified digital signatures, since the skill does image stamping only, meaning it places a picture of a signature or initials on the page. The third is PDF creation, because the skill works on existing PDFs only. Its intended use is interactive work on a document you already have, such as annotating, highlighting, stamping, filling form fields and reviewing markup together in the viewer.